The Ideals plugin for Claude, a Claude marketplace plugin for running an Ideals data room, lists five tools for managing users and groups:

```
add_users_to_project
delete_users
create_group
delete_groups
get_group_details
```

Two of the names deal with users, adding them to a project and deleting them. The remaining three deal with groups: one creates a group, one deletes groups and one gets a group's details.